**A setup step for Pro users**

Pro subscribers need to open `/config` in Claude Code and turn on dynamic workflows before they use the Claude Security plugin. A paid plan is one of five ways to run that plugin. The other four, as Anthropic's changelog of Nov 24, 2026 lists them, are the Claude API, Amazon Bedrock, Google Cloud's Agent Platform and Microsoft Foundry.